**We're moving our agent to a different Claude model. The task budget, last-call message and clock all behaved on the old one, so they carry over unchanged, yes?**

Check before assuming that. All three are signals, meaning counts that the model can see and pace itself to. Some Claude models read harness text (text that your agent code adds) as a possible prompt injection when it sits inside a tool result or straight after one. Since the behavior depends on the model, a good record on your old model tells you little about the new one. Read the migration guidance for the target model before adding any signal that it will see, whether a task budget, a last-call message or the elapsed time, and then confirm the result on your eval.